**Allowing only `http` and `https`**

Ordinary web addresses over `http` and `https` cover the needs of most browser drivers. Anything else that you didn't plan for, including `file:`, `data:`, `view-source:`, and `javascript:` URLs, has to be rejected by code that you supply, because the SDK passes URLs along with no scheme test of its own. This requirement falls on the driver behind the Claude browser toolset, the beta class available in the Python SDK and the TypeScript SDK.